**The real entry point as the runner's target**

The real entry point is the code path through which a Claude-powered application is actually invoked, and it is what an eval runner must call. The runner is the script, CLI or test suite that passes each input to the app. If it rebuilds the Claude call from scratch instead, that copy diverges from production without any warning, and the eval ends up grading something other than the app.